**I have self-hosted Claude Managed Agents on both Compose and Kubernetes. Is the test-email command identical on the two?**

The `check-mail` arguments match, but the exec wrapper and the binary path differ. On Docker Compose:

```bash
docker compose exec cma-server /opt/cma-server/bin/linux_amd64/cma-server check-mail \
  -config /etc/cma-server/config.yaml -to user@example.com
```

If the Docker Compose host is Arm, replace `linux_amd64` with `linux_arm64`. On Kubernetes:

```bash
kubectl -n cma-server exec deployment/cma-server -- /usr/local/bin/cma-server check-mail \
  -config /etc/cma-server/config.yaml -to user@example.com
```

In either setup, `check-mail` sends a test email to the `-to` address and tells you whether the SMTP server accepted it. Substitute each real recipient for `user@example.com` in turn.